**What am I signing up for operationally by offering Linked billing?**

*Small team here. Is there a separate agreement, and does Anthropic handle the support side?*

You accept the Linked Billing Beta Terms at the moment you create your app. Linked billing is a beta feature of Claude Platform OAuth that lets customers pay for your product's Claude usage through their own Claude organization.

Support stays with you. You handle everything about your app, including the Claude usage that you bill to a customer. From Anthropic, customers get just two things in their Claude Console: the approval page and the Linked platforms page. Any other question about your app comes to your team, so tell customers how to reach you.